# How to Look Up a Zoom OAuth Error with the Zoom Plugin for Claude

The Zoom plugin is a partner-built Claude plugin in Anthropic's `anthropics/knowledge-work-plugins` repository on GitHub. It helps with planning, building, and debugging Zoom integrations. These steps cover an OAuth (authorization) error that appears while you work on a Zoom app's redirect URI, the address used in the app's redirect flow.

**1. Open the troubleshooting page.** Inside the plugin's OAuth skill, the page on redirect URI problems is at this path:

```
partner-built/zoom-plugin/skills/oauth/troubleshooting/redirect-uri-issues.md
```

**2. Compare your error code with the listed range.** According to that page, common Zoom OAuth error codes run from 4700 to 4741. The page gives the range only and does not explain what each code means.

**3. Follow the link to the error reference.** For details on a specific error, the page sends readers to `../references/oauth-errors.md`, which it describes as the complete error reference. Relative to the troubleshooting folder, that link leads to the `references` folder of the same OAuth skill.

**4. Use a slash workflow if the setup itself is in question.** The plugin implements explicit slash workflows as skills under `skills/`. Its README describes `/setup-zoom-oauth` as the workflow to "Choose the auth model, scopes, and redirect flow for a Zoom app". For triage of a broken Zoom integration, the README lists `/debug-zoom`.